The message `exceeds limit 100` concerns the route limit of an MCP tunnel in Claude Enterprise, and it's written to the tunnel client's log. There are three ways to respond. You can remove routes from the tunnel, you can move some of them to another tunnel, or you can ask your Anthropic account team about the route limit.